A watchdog that flags a Claude Messages API stream as stuck once status lines stop coming can misfire, since reasoning may go on after the final line. For continued progress display in that quiet period, an estimated token count can be added to the same stream. The status lines in question are thinking titles, a beta feature that a streamed request enables with `thinking.display` set to `"titles"` and the `thinking-display-titles-2026-12-01` beta.